The Continue/Stop prompt is an addition to Claude Code's VS Code and JetBrains panels in version 2.1.281. It appears when auto mode falls back to billed classifier requests, and it lets the user choose whether to continue or stop. The prompt took the place of a warning line that gave the user no way to respond.